A bike shop's inventory assistant has more plumbing than business logic. Its developer maintains code that calls the Claude API, checks `stop_reason`, runs functions, catches exceptions, appends results and repeats.

The tool runner, an SDK abstraction in the beta namespace, performs that loop and handles error wrapping, result formatting and conversation management internally. In the Python SDK, the `@beta_tool` decorator turns an ordinary function into a runnable tool and derives the input schema from its signature.

```python
import json
import anthropic
from anthropic import beta_tool

client = anthropic.Anthropic()

@beta_tool
def check_stock(part: str) -> str:
    """Check stock for a bike part.

    Args:
        part: Part name.
    """
    return json.dumps({"part": part, "in_stock": 4})

final_message = client.beta.messages.tool_runner(
    model="claude-opus-5-6",
    max_tokens=1024,
    tools=[check_stock],
    messages=[{"role": "user", "content": "Do we have brake pads?"}],
).until_done()
```

The `until_done()` call returns the final message once the loop completes, and the answer is in its `text` blocks.